**A regular client who always pays late**

Dana runs a two-person landscaping business, and one of her steady clients has been late on most of his recent bills. She has already sent friendly nudges and wants to see what a stronger email looks like.

Anthropic's Small Business plugin, in the anthropics/knowledge-work-plugins GitHub repository, has a skill called invoice-chase. Among its reference files is `firm-reminder.md`, a sample payment reminder written for a made-up customer, Smith LLC, which owes USD 450 on an invoice 47 days past due and paid late on 3 of its last 4 invoices. The example gives that customer the score `repeat-late` and pairs it with a Firm tone. Dana's client fits the same pattern, so the sample is a close model. The plugin's README notes that it does not provide financial or legal advice and that she should review outputs before use.